**"cannot be modified" and other near misses**

"cannot be modified" appears in a Claude API error that resembles the "bound to a different conversation" error seen on models with preserved thinking, such as `claude-sonnet-5-6`, but is a different one. The same goes for a message that ends right after "Invalid `signature` in `thinking` block", and for messages about `budget_tokens`, `temperature`, or a prefilled reply. None of them says the block is bound to a different conversation, and setting the beta option `prefix_mismatch_behavior` might not clear them.